Word-for-word copying from curriculum materials is off limits when Claude adapts a lesson built on OpenSciEd or Illustrative Mathematics. The ban covers problem contexts, comprehension questions, investigation prompts, activity narratives and any text written for students. What the curriculum can legitimately inform is how the lesson is structured, its scope, the context of its tasks and its alignment to standards; the writing itself has to be new. Subject-level specifics sit on a **Copyright** line in each reference file. This is the copyright guardrail of Anthropic's k12-lesson-differentiation skill.